A community radio station feeds Claude's traffic bulletins to a speech synthesizer that accepts one plain string. The old code handed it `completion.completion`, and a second path used `stream=True` to fill the presenter's screen as the words arrived. Both relied on Text Completions, which the `anthropic` Python SDK 1.x removes in favor of the Messages API.

A reply from `client.messages.create()` holds its output in `message.content` as blocks. The equivalent of the old string comes from keeping the blocks whose type is `"text"` and joining them:

```python
bulletin = "".join(block.text for block in message.content if block.type == "text")
```

The presenter's screen needs a different method, not a flag on the old one. A `stream=True` completion is replaced by `client.messages.stream(...)`, and the text is read from its `text_stream`.